**Design note: an internal admin tool for linked Claude organizations**

*Context.* The tool serves a company whose parent organization holds two linked organizations: a Claude Enterprise organization, for Claude apps such as claude.ai, and a Claude Console organization, for building with the Claude API.

*Decision 1: model parent-level items once.* The tool's data model stores three things on the parent record and does not copy them onto each linked organization. Single sign-on is configured on the parent for all linked organizations. Features such as the Compliance API are switched on a single time and then hold for every linked organization. Groups, which tie Claude Enterprise members to custom roles, also belong to the parent.

*Decision 2: hold one admin credential per organization kind.*

| Organization | Credential | Reach |
|---|---|---|
| Claude Console | Console Admin API key | The whole organization |
| Claude Enterprise | Enterprise Admin API key | The APIs its scopes cover |

For the Console key, the setup screen tells the operator that an admin must create it, since no other role can. For the Enterprise key, the screen lists the APIs the tool calls, so the scopes can be checked against them.

*Decision 3: record when the Console key was created.* The Compliance API reads records for audits. A Console Admin API key can read activity records (the Activity Feed) through it when the key was created after the Compliance API was turned on. The tool therefore asks the operator which came first. If the key is older, the activity view requests a newly created key.

*Consequence.* Setup runs in this order: turn on the Compliance API for the parent, then have an admin create the Console key.